**Look before the next apply absorbs it**

A developer of a concert-streaming app heard that a teammate had turned on the deploy pipeline's federation rule in another workspace without touching Terraform. She wants to know which workspace it was and who did it, but an ordinary plan reports no changes.

With the Anthropic Terraform provider, run a refresh-only plan:

```bash
terraform plan -refresh-only
```

Its output shows the added workspace in the rule's `workspace_ids` attribute. Timing matters: the next `terraform apply` saves the new list in state, and from then on no plan shows the change. The rule stays enabled in that workspace throughout.

For the second question, use the Compliance API. It records each enabling or disabling of a federation rule in a workspace made outside Terraform, along with who made the change.